# Handoff checklist: opening the Access Transparency feed on Claude Platform on AWS

Use this list when one person manages AWS permissions and another administers Claude. The goal is to read Access Transparency events, which record views of covered content by Anthropic employees and arrive on the Compliance API Activity Feed.

**For the IAM owner**

- Allow `UpdateComplianceSettings`, which the Compliance API toggle needs.
- Allow `ListComplianceActivities`, which reading the feed needs.
- Alternatively, use the `AnthropicFullAccess` policy, which includes both.

**For the Claude administrator**

1. From the AWS Console, sign in to the Claude Console with the Admin role.
2. Open the Compliance page at platform.claude.com/data-controls/compliance and turn on the **Compliance API** toggle.
3. Read the feed.

The general procedure for reading these events follows the same order: Compliance API first, feed second. It uses a Compliance Access Key or an Admin API key, and an Admin API key created before the Compliance API was turned on can't read the feed.

**Which workspaces to expect events from**

If Access Transparency was turned on by attaching a customer-managed encryption key (CMEK), take the first case that matches:

1. The organization offers Enterprise Frontier Safeguards to its customers and carries their traffic: it turns on one workspace at a time, not organization-wide.
2. Claude Platform on AWS, Claude Platform, or Claude Models on Google Cloud (Anthropic managed): only the workspace that the key is attached to.
3. Claude Enterprise: the whole organization, without coverage of content in claude.ai.